**Q: I've been reading about the later rounds of `/math-proof:siege` and I'm curious: can the judge use a few queries to tidy up side results it has already proved?**

As a rule it can't. Item (a) of the Escalation rule, in force from round ESC_ROUND while no complete proof or refutation is in hand, requires every query to attack. The target is the missing statement (the proof's one unproved step), the [GOAL] claim itself, or a question whose answer would settle or strictly reduce one of them. Settling it for only part of the objects is not a reduction. Writing up, polishing, re-deriving or verifying results that do not complete the [GOAL] chain belongs to the proof-writing steps after the rounds, which have their own query budget. A limited exception exists in the final two rounds.